**Decision Guide: Which ClassDojo AI Feature Fits Which Need**

ClassDojo, an education company serving teachers, kids and families, uses Claude across several products. This guide matches needs to features as Anthropic's case study on ClassDojo describes them, and it separates products described as in use from initiatives listed as future innovations.

**If a teacher needs a lesson plan, a classroom activity or an intervention for one student,** the feature is Sidekick. Every teacher gets this AI teaching assistant, and Claude powers it.

**If a tutor needs to prepare for a session,** the feature is Dojo Tutor. Claude analyzes earlier sessions and produces custom lesson plans.

**If a family wants to see how tutoring is going,** the feature is again Dojo Tutor, where Claude turns tutoring sessions into highlight reels that show a child's progress.

**If access to a school space has to be limited to the right people,** ClassDojo's safety and identity verification applies. Claude powers conversational verification flows designed to admit only authorized users, which the case study says improves security while feeling more natural to the user.

**If the need is one of the following,** the matching item appears in the case study's list of future innovations, the initiatives with which ClassDojo was expanding its AI offerings:

- Reading practice with an AI tutor corresponds to Dojo Sparks, an AI reading tutor.
- Tutoring that combines AI and people corresponds to Enhanced Dojo Tutor, which has hybrid AI-human tutoring capabilities.
- Assessment tailored to one student corresponds to Diagnostic Helper, intended for personalized academic assessment.